# Code review: a Claude API coding agent that should remember past sessions

**Change under review.** The agent fixes bugs in repositories submitted by outside contributors, and it is expected to keep track of decisions made in earlier conversations. The proposed JSON `tools` array:

```json
{
  "tools": [
    { "type": "text_editor_20250728", "name": "str_replace_based_edit_tool" },
    { "type": "bash_20250124", "name": "bash" }
  ]
}
```

**Comment 1: the pairing is right.** The text editor tool reads and modifies files, and the bash tool runs tests and build commands. Together they support the canonical development loop, in which the agent inspects code, edits it, runs the tests and repeats.

**Comment 2: restrict what the tools can reach.** Both tools are client-executed, meaning that our application carries out the calls and decides which files and commands are accessible. Contributor repositories are untrusted code. Please add a constrained working directory and a command allowlist before merging.

**Comment 3: nothing here carries state between conversations.** The requirement to recall last week's decisions calls for the memory tool, which persists state across conversations. It belongs in the same array:

```json
{
  "tools": [
    { "type": "text_editor_20250728", "name": "str_replace_based_edit_tool" },
    { "type": "bash_20250124", "name": "bash" },
    { "type": "memory_20250818", "name": "memory" }
  ]
}
```

**Author's question:** will adding memory alter how editing or bash calls work?

**Reviewer's reply:** No. Memory is orthogonal to the other tools and leaves their behavior unchanged. It adds a place where Claude can record facts and retrieve them later, facts that would otherwise disappear when the context window resets. The editor and bash still do the work, so the restrictions in comment 2 are needed either way.